Turning thinking off will not clear a 400 error from Claude Haiku 5.5 if the conversation ends on an assistant turn. The model requires `messages` to finish with a user turn whether thinking is on or off. Code written for Claude Haiku 4.5 may trip over this, because that model continues a trailing assistant turn when thinking is off. The technique being rejected is called assistant prefill.